Rafael is a freelance web developer with a personal Claude Max subscription. His main client also pays for access to the Anthropic API. He wants to decide whether his conversations help train future models, and he wonders whether one set of steps handles both accounts.

The Anthropic Privacy Center instructions for changing model improvement privacy settings are written for consumer products such as Claude Free, Pro and Max. They also apply when an account on one of those plans uses Claude Code. Rafael's Max account therefore qualifies, and he can use the "Help Improve Claude" toggle under Settings > Privacy for his chats and coding sessions.

The client's API access is a different case. Commercial products such as Claude for Work and the Anthropic API are covered separately, so Rafael should not read the consumer instructions as describing that account.